**When admin-managed plugins haven't arrived yet**

In an organization where an admin manages plugins, a user preparing SOX controls documentation in Claude Cowork may find that the suggested plugin can't be added yet. There is no need to wait. Claude still drafts the narrative, the risk and control matrix and the flowchart from the documentation prompt and the walkthrough notes, because the Finance plugin, home of the `/sox-testing` skill, is a step that can be skipped.